**Decision guide: which part of the Fibery plugin fits the job?**

The Fibery plugin in the Claude marketplace on claude.com has two stated purposes. Its listing says that a user can describe how a company, team, shop or club works and get it running in Fibery, and that the plugin also audits the user's workspace. The situations below match a need to a component.

**A process has no Space in Fibery yet.** The component for this is fibery-architect, which designs and builds a ready-to-run Fibery Space for any process. A club setting up a volunteer program or a shop tracking repair orders would be within the range that the listing names, which also includes sales, OKRs (objectives and key results) and production queues. The Space is built directly in the connected workspace.

**A Space is in use but needs changes.** This also falls to fibery-architect, since it can change a Space the team already runs. Its listed scope includes databases and fields, workflows, and links to existing databases.

**The workspace may contain leftovers.** Here the component is fibery-health, which checks the health of a Fibery workspace or Space. Copied, test and empty Spaces and databases are among the things it looks for.

**The way a Space was built is in doubt.** The check by fibery-health covers how the workspace or Space is built. Status kept in selects, wrong state types, twin select options and missing descriptions are all on its list.